**I thought newer Claude Desktop versions use OpenSSH on Windows, yet my old hosts still connect with the built-in client. Is something broken?**

That's expected. From Claude Desktop 4.16336.0, the OpenSSH default for SSH remote sessions covers new hosts. With `sshTransport`, the setting that chooses the SSH client, unset or `auto`, a host that the device has reached only with the built-in client stays on it, unless the cause was temporary. To move those hosts on a device with a usable OpenSSH client, set `sshTransport` to `system-openssh`.

Check the client as well. A device with no usable OpenSSH client (Microsoft OpenSSH 9.4 or later) and no `sshClientPath` uses the built-in client for every connection, whatever `sshTransport` says.